**If Claude Code kicks off a long job on my MCP server, Claude just sits there until it's finished, right?**

Not when the call becomes an MCP task, meaning a long job that the MCP server runs itself (Claude Code v2.1.304 or later). In the main conversation, the tool call comes back as soon as the server has accepted the job, and Claude carries on with other work. The exception is when you have made Claude wait for the result. While the job runs, the footer displays a count like this:

```text
1 MCP task
```

Claude Code keeps track of the job by checking the task's status.